**Q: A colleague says Firefox needs version 90 or newer for virtual backgrounds in the Zoom Video SDK. Is that true, and is Firefox otherwise fine?**

Your colleague is right. The troubleshooting guide in the Zoom plugin for Claude says virtual background on Firefox requires version 90+, and its solution is to update Firefox. That is a higher bar than the guide's general compatibility checklist, which lists Firefox 75+ as supported, so a supported Firefox may still be too old for virtual backgrounds. The guide's Firefox table has one other entry: there are some WebRTC issues, and it recommends using Chrome if that is critical.